Freeing up room under a Claude Platform organization's workspace maximum never involves one particular workspace, for two reasons. It isn't counted toward the maximum in the first place, and it can be neither archived nor deleted. Its name is fixed as well, so an Update Workspace request that tries to rename it is rejected. Every organization has this workspace, called the default workspace.